**Q: One of our Claude Platform organizations is hard to classify. Can I pick Customer use for now in EFS setup and correct it once we've talked it over?**

Have the conversation first. **Customer use** is one of the Enterprise Frontier Safeguards (EFS) setup choices that your company can't reverse on its own, so it's a poor placeholder.

The Verification Portal asks how each organization is used, and the answer has to match real use, judged by the EFS setup guide's definitions of internal use and customer use. A product for people outside your company, for example, counts as **Customer use**. Work out the answer for every organization before you start the setup flow. The choice also affects the data retention exemption, which covers only eligible organizations that are for internal use. EFS is in beta.